Claude needs business context in the prompt to make helpful campaign budget recommendations. Useful context includes current metrics, target metrics and industry benchmarks. An example from Claude Academy reads: "Our target ROI is 300%+. Enterprise customers have 3x higher LTV than SMB. Industry benchmark is 200-250% ROI. I can shift up to 30% of budget based on performance." Here ROI is return on investment, LTV is customer lifetime value, and SMB means small and medium-sized businesses.